# Worked example: verifying a subdirectory CLAUDE.md in Claude Code

A developer starts Claude Code at the root of a repository and wants extra instructions for `src/billing/`. She decides on a second CLAUDE.md, an instruction file for Claude, inside that folder.

She creates it from her shell rather than asking Claude to write it, which is the way to test a new one:

```bash
echo 'Use plan mode for changes in this folder.' > src/billing/CLAUDE.md
```

Next she runs `/context all`. The **Memory files** list shows the root `CLAUDE.md`, as it should: that list covers the CLAUDE.md and CLAUDE.local.md files that load at launch, and a launch-time file missing from it is invisible to Claude, which is a reason to check whether its location gets loaded for the session. The billing file isn't listed, and that is expected. A `CLAUDE.md` in a subdirectory of the working directory loads on demand.

She asks Claude to read a file in `src/billing/`, and a `Loaded` line with the path of the new `CLAUDE.md` appears in the terminal.

For an ongoing record, she turns to the `InstructionsLoaded` hook. It can log which `CLAUDE.md` and rules files load, at what moment and for what reason, which helps with lazy-loaded subdirectory files and path-specific rules.

Her last question is about size. The limit of 200 lines or 25KB doesn't apply here, since it governs only `MEMORY.md`, the index of the auto memory notes that Claude writes itself. Claude Code skips a CLAUDE.md over 4 MiB, but subdirectory CLAUDE.md files and path-scoped rules have a smaller per-file limit of their own.